An eval with a quality bar is the first step that the Claude Cookbook on latency optimization recommends for speeding up a Claude API agent. The quality bar is the lowest quality you will accept, decided up front. Build the eval on your own tasks and rerun it on every change, because some of the fastest settings fail on accuracy. After testing combinations of latency levers, ship the fastest one that clears the bar.